**Planning latency and token limits for schema-constrained responses**

Three numbers matter when a service adopts structured outputs in the Claude API, the feature that holds a response (`output_config.format`) or a tool input (`strict: true`) to a JSON schema.

**24 hours.** A schema that the API hasn't seen has to be compiled, and that one-time cost makes the first request slower. Requests that reuse the schema draw on a 24-hour cache. Claude Opus 5.6 and Claude Sonnet 5.6 are an exception to plan for: they can compile the same JSON output schema again on a later request, and frequent compiling can produce a 429 or a 529.

**Twice the expected output.** On Claude Opus 5.6 and Claude Sonnet 5.6, output that is not returned can still count toward `max_tokens`. A reply expected to take 1,500 tokens therefore gets a limit of about 3,000. If a response ends with `stop_reason: "max_tokens"`, its output may be incomplete, and the remedy is a higher `max_tokens`. A larger limit does not address `stop_reason: "refusal"`, where Claude declined for safety reasons and the output may not fit the schema.

**30 seconds.** Streamed structured output from these two models comes in larger pieces, and pings can be 30 seconds apart during a long pause. An idle timeout of 20 seconds could cut off a healthy stream, so the timeout needs room above that gap.

The choice of delivery stays open. Structured outputs work with streaming and with the Batches API, they can be combined with extended thinking, and token counting works with them as well.